**I've always assumed that a tool's input from the Claude API is well-formed JSON by the time my client sees it. Does that hold with Fine-grained Tool Streaming?**

No, drop that assumption for this feature. Fine-grained Tool Streaming delivers a tool's input to your client while the input is still being written. What you hold at a given moment may be partial JSON, and it may be invalid JSON.

Your client therefore needs a path for both cases. Code that parses the input and expects success every time is not ready for Fine-grained Tool Streaming. Build handling for partial and invalid JSON before you enable it, and confirm the feature's availability for your setup as well.